Amara, an operations analyst, has watched her startup's automated assistant sort the same simple requests for a year. She asks why some companies hand their systems steadily bigger jobs while hers never moves on.

Anthropic's article "Building AI agents for startups" (November 3, 2025) offers an explanation. It argues that three capabilities separate AI agents that get more responsibility from agents that stay stuck handling simple tasks. They are modularity (components can be swapped and added without a rebuild), visible decisions (the team can trace how a conclusion was reached), and human-in-the-loop design (specific situations are flagged for approval). Anthropic also says that building these takes time and experience, and gives that as the reason starting small matters so much. Amara can check which of the three her company's agent lacks.